**Q: Does the market-researcher agent in Anthropic's financial-services repo need a ticker to get going? I assumed it covered one company at a time.**

It starts from a sector or a theme, not a ticker. The `market-researcher` template in anthropics/financial-services belongs to the equity-research vertical and turns that sector or theme into an overview, a landscape, peer comps and a shortlist of ideas. When deployed as a Claude Managed Agent, its steering event (the message that directs the session) has this form:

```
Primer: <sector or theme>, angle: <text>
```

The work is divided among three leaf workers, the subagents it delegates to: sector-reader, comps-spreader and note-writer. Of the three, note-writer alone has the `Write` tool.